**Testing a hard limit that moved into a tool**

While two subagents are being merged, a hard limit that one of their prompts used to state may be moved into a tool. To show the limit still works, the tool is invoked directly with an input it has to refuse, and that check stays in place as a unit test. Step 2 of Anthropic's single-agent-loop-kit sets this requirement under the heading "Prove any rule you moved".